# How to page through an organization's API keys

The Claude API's beta List API Keys endpoint, `GET /v1/organizations/api_keys`, uses cursor pagination. A cursor is the ID of an object that marks a position in the list, and each request asks for the page on one side of that position.

**1. Pick a page size.** The `limit` query parameter sets how many items one page holds. It accepts values from `1` to `1000`, and the default is `20`.

**2. Fetch the first page without a cursor.**

```bash
curl "https://api.anthropic.com/v1/organizations/api_keys?limit=100" \
    -H 'anthropic-version: 2026-10-21' \
    -H "Authorization: Bearer $ANTHROPIC_API_KEY"
```

**3. Read the paging fields.** Alongside `data`, the array of `BetaAPIKey` objects, the response carries `first_id` and `last_id` (each a string or null) and the boolean `has_more`.

**4. Move forward.** When `has_more` is true, store the response's `last_id` in a shell variable such as `LAST_ID` and send it as `after_id`. The endpoint returns the page immediately after that object.

```bash
curl "https://api.anthropic.com/v1/organizations/api_keys?limit=100&after_id=$LAST_ID" \
    -H 'anthropic-version: 2026-10-21' \
    -H "Authorization: Bearer $ANTHROPIC_API_KEY"
```

**5. Move backward if needed.** Sending the response's `first_id` as `before_id` returns the page immediately before that object.

**6. Stop at the end.** Repeat until `has_more` is false. The flag describes the requested page direction, so it refers to later results when paging with `after_id` and to earlier results when paging with `before_id`.